**Mapping a requested tool name to application code**

A tool request from the Claude API gives the application a name and a set of arguments, and the application has to turn them into a function call. In Anthropic's Python insurance chatbot, the name `get_quote` leads to `get_quote(**func_params)` and the result string `f"Quote generated: ${premium:.2f} per month"`. A premium of 100 becomes "Quote generated: $100.00 per month". Unrecognized names end in an exception reading "An unexpected tool was used". The `ChatBot` class invokes this routing as follows:

```python
result = self.handle_tool_use(func_name, func_params)
```

The dispatcher is the `handle_tool_use` method.